# Questions CLI users ask about the Claude Desktop Code tab

**If I pick up my terminal session in Desktop, do I get a duplicate?**
No. When you type `/resume` in a local Desktop session and select a session started from the Claude Code CLI, Desktop continues that same session with its whole conversation and context. Running `claude --resume` in the terminal later still finds it.

**Does Claude keep what it knows about my project?**
CLAUDE.md files supply project memory to both the CLI and Desktop. Auto memory notes are available in both by default when you work in the same repository or folder on your computer. On Windows, expect notes from a WSL session to usually remain apart from notes saved outside WSL.

**Where do I set the model?**
Use the model picker in the row under the prompt box. It takes the place of the `--model` flag and the `ANTHROPIC_MODEL` environment variable, and it also lets you switch models partway through a session.

**Can a whole session run as one of my subagents, as with `--agent`?**
Yes, in a new local session. Type `@` and choose a user-level subagent. Its system prompt and tool restrictions govern the entire session, while the model comes from the model picker.

**What replaces my other everyday flags?**

- `--permission-mode` becomes the mode selector.
- `--verbose` becomes Verbose view mode.
- `--resume` and `--continue` become a click on a session in the sidebar, or `/resume` in the prompt box for a session started from the CLI.